**Letting people follow a long task without the terminal**

When Claude Code works through something lengthy, such as a migration plan, teammates may want to see how far it has come without reading terminal output. Have Claude publish the plan as a checklist page on claude.ai, check off each item on completion, and note whatever it skips. That page is an artifact, a feature of Pro, Max, Ultra, Team, and Enterprise plans. It starts out private, so share it first; then people who have the link can watch the work advance while Claude keeps it current.